To shut down in the documented order, a Zoom Meeting SDK app on macOS first handles leaving or ending the meeting and afterwards cleans up the SDK and tears down the process. No step follows that cleanup and teardown. These are steps 5 and 6 of the Core Sequence in the macOS Lifecycle Workflow reference, part of the Zoom plugin for Claude in the `anthropics/knowledge-work-plugins` GitHub repository.